Ana likes keeping her Windows setup in one script, so she added Claude Code's install folder to PATH in her PowerShell profile. `claude` runs fine in her own PowerShell windows, yet VS Code still reports `Could not locate the Claude CLI on PATH` when she opens Claude Code in the integrated PowerShell terminal.

The Claude Code VS Code extension doesn't run the PowerShell profile, so a PATH edit that lives only there never reaches it. Ana needs to set the PATH entry as a user or system environment variable. She then has to restart VS Code. The extension checks the PATH that VS Code captured when it started, so a PATH change takes effect only after a restart.